**Does my Claude Agent SDK project have to live in a special directory?**

*The tutorial I followed made a folder called `my-agent`. I assumed the SDK only works there, or that I have to register each file the agent may see. Is that right?*

No, the `my-agent` folder is just a fresh directory for the quickstart exercise:

```bash
mkdir my-agent
cd my-agent
```

For your own projects, you can run the Claude Agent SDK from any folder, in Python or TypeScript. By default it has access to the files in that directory and in its subdirectories, so there is no need to register files one at a time. If you run it from the root of a repository, the nested folders beneath that root are included in what it can reach by default.